Meeting briefings made from live data in seconds rather than hours is the result that one Anthropic customer reported for its sellers. The same customer said that, as its sales team grows, each new rep begins with a full picture of the law firms it serves. The company is Legora, the claim comes from its Chief Financial Officer, David Eckstein, and the tool he credited is the Salesforce in Claude plugin.